Hannah, a contractor automating setup for a design studio, needs her Go program to create the container that credentials belong to, then read it, change it and see which ones already exist.

In the Anthropic Go SDK, that container is a vault, managed through the beta service `client.Beta.Vaults`; credentials sit beneath it in `client.Beta.Vaults.Credentials`.

```go
vault, err := client.Beta.Vaults.New(ctx, newParams)
fetched, err := client.Beta.Vaults.Get(ctx, vaultID, getParams)
changed, err := client.Beta.Vaults.Update(ctx, vaultID, updateParams)
page, err := client.Beta.Vaults.List(ctx, listParams)
```

`New` takes `anthropic.BetaVaultNewParams` and sends POST /v1/vaults. `Get` takes `anthropic.BetaVaultGetParams` and sends GET /v1/vaults/{vault_id}, while `Update` takes `anthropic.BetaVaultUpdateParams` and sends POST to that path. These three return `*anthropic.BetaManagedAgentsVault`. `List` takes `anthropic.BetaVaultListParams`, calls GET /v1/vaults and returns `*pagination.PageCursor[anthropic.BetaManagedAgentsVault]`.